A consumer electronics site offers a shopping helper that handles both quick questions about a release date and comparisons of six laptops. The developer's system prompt asks for "only a few searches," but he wants a limit that is enforced.

Claude's web search tool has `max_uses` for this purpose in the Messages API. It limits the number of searches in a single turn, and failed searches count against it, so a very tight cap can be spent partly on lookups that returned nothing useful.

Typical usage helps him choose values. Single-fact queries typically take 1–3 searches, while comparative or multientity research can take 10 or more. He could give the quick-answer feature this definition and set a higher number for the comparison feature:

```json
{"type": "web_search_20250305", "name": "web_search", "max_uses": 3}
```